`setCustomAccountNameLabelTags` is the TRES Finance GraphQL mutation that sets tags on an address. It replaces the existing tags entirely and does not add to them. The `tres-import-contacts` skill in the TRES Finance plugin for Claude Code does no automatic merging, so a user who only wants to add tags has to merge them with the existing ones first. The skill tells Claude to flag this when updating existing contacts that already have tags.

```graphql
mutation SetContactTags($identifier: String!, $tags: [String]!) {
  setCustomAccountNameLabelTags(identifier: $identifier, tags: $tags) {
    accountTxsSummary {
      accountIdentifier
      displayName
    }
  }
}
```